For calendars, events and meeting records, the tool names to look for on Tana's Claude marketplace page fall into three groups. Calendars are covered by `listCalendars`. Events appear in three names: `listEvents`, `readEvent` and `createEvent`. Transcripts appear in `readFullTranscript`. All five belong to the tool list published for Tana, the product whose tagline on claude.com is "Your meetings, decisions, and docs as Claude context."